**Q: We generate code from the MCP TypeScript schema. Since SEP-2577 deletes the sampling and roots types, do I need to vendor copies of them?**

SEP-2577 doesn't delete them. This Model Context Protocol (MCP) proposal, created on 2026-04-14, deprecates Roots, Sampling and Logging by adding `@deprecated` JSDoc annotations to the relevant items in `schema/draft/schema.ts`. JSDoc annotations are tags inside code comments, and the proposal states that no types, interfaces or union members are removed. Definitions such as `Root`, `CreateMessageRequest` and `LoggingLevel` stay in the schema with a deprecation tag attached.

Removal comes later, if at all: specification versions released more than one year after the deprecating version MAY remove these features entirely. SEP-2577 records the design as accepted, so check the current MCP specification for anything changed after finalization.